A logistics firm has a Claude Enterprise organization for office staff and a Claude Console organization for its engineers, both joined to one Enterprise parent organization. Hamza, the identity lead, wants automatic accounts but does not want dispatchers appearing in Console.

SCIM directory sync combined with group mappings fits. SCIM alone provisions everyone assigned to the Anthropic app in the Identity Provider (IdP) to all organizations joined to the parent. With group mappings, which link IdP groups to roles, users in at least one mapped group are provisioned automatically, with the appropriate role, to only the organization or organizations where that group is added.

Hamza adds the engineers' group in Console and the staff group in Claude. From then on, role and seat type changes propagate automatically from group membership, and a user is removed automatically when group access is revoked.